**Fields of a requester entry**

In the Claude API's beta Connectors API, List Connector Request Requesters returns a `data` array in which each entry records one member's request for a directory connector. An entry has eight fields: `actor`, `created_at`, `directory_connector_id`, `resolution_id`, `resolved_at`, `resolved_by`, `status` and `type`. The endpoint serves Claude Enterprise organizations without HIPAA readiness enabled and needs the header `anthropic-beta: ce-connectors-2026-09-16`.

```json
{
  "actor": {
    "email_address": "email_address",
    "name": "name",
    "type": "user_actor",
    "user_id": "user_id"
  },
  "created_at": "2019-12-27T18:11:19.117Z",
  "directory_connector_id": "directory_connector_id",
  "resolution_id": "resolution_id",
  "resolved_at": "2019-12-27T18:11:19.117Z",
  "resolved_by": {
    "email_address": "email_address",
    "name": "name",
    "type": "user_actor",
    "user_id": "user_id"
  },
  "status": "approved",
  "type": "connector_request_requester"
}
```